Scaling operations while holding headcount at 700 people, raising efficiency dramatically, and giving up nothing on the standards applied to investment analysis and decision-making: this was the challenge that led the manager of Norway's sovereign wealth fund to adopt AI. The organization was Norwegian Bank Investment Management (NBIM), and its case is recounted in Anthropic's financial services guide to building autonomous AI agents.